A brand director has to estimate how long a new look will take to roll out over many country websites, and she searches for a recent benchmark. etoro's "Know better" rebrand is one. According to Anthropic's case study, the trading and investing company launched it in ten weeks versus 6+ months. The work had to cover more than 22 websites and the localized work beneath them, compliant in every territory. etoro's teams worked with Curious Endeavor, a brand-implementation partner, in two stages. They ran the research and strategy on custom methods built with Claude, and then did the full implementation through Claude Design, using it to build pages and components in Figma. CEO Yoni Assia said the effort went "from nothing to a working operation in about ten weeks."